A software architect at a travel booking company worries that six teams, each asking an AI agent for a sign-in flow, could end up with six different designs, none of them tested. She already has one implementation that the company has tested and approved. Anthropic's guide "Scaling agentic coding across your organization" recommends a security pattern library for this purpose: a repository of approved security patterns that Claude Code can reference. The guide uses authentication as its example. Instead of letting Claude Code improvise authentication logic, a team provides tested, compliant examples that it should follow. The architect's task is to build that repository, place the approved sign-in implementation in it with the company's other approved patterns, and make it available for Claude Code to reference.